Pydantic's `json_schema_extra` (Python), Zod's `.meta()` (TypeScript) and schemas from MCP servers can each put keywords into a schema that are not part of JSON Schema, for instance a custom `x-order`. The Claude SDKs leave such keywords in place in strict tools (tools with `strict: true`) and in raw schemas. On Claude Opus 5.6 and Claude Sonnet 5.6, a structured outputs request carrying one of them returns a 400.